# Whose side is the problem on? Sorting Linked billing errors by cause

Linked billing, in beta under Claude Platform OAuth, lets your app charge Claude API requests to a customer's Claude organization. Its errors trace to different places, and grouping them this way shows where to look first.

## Your app's setup

`unauthorized_client` comes from the code exchange at `auth.claude.com`, before anything is billed. It usually has one of three causes: the app lacks an operator service account, the app lacks a default workspace, or the workspace has been archived.

## The customer's account

The remaining codes appear when a customer-billed request is refused. On `/v1/messages`, read them from `error.details.error_code`.

`linked_organization_spend_limit_reached` covers three situations that look identical from your side:

- The customer's spend through your app has hit their cap.
- Their organization has hit its own monthly spend limit.
- No credit on their account is able to pay.

The name mentions a limit, but an account without usable credit gets the same code. A message that tells the customer only to raise a cap may therefore miss the cause.

`user_profile_not_billable` can mean that the organization can't be billed at all. Having no billing set up is one example.

## The clock

`user_profile_billing_not_authorized` can be temporary. A connection may take roughly 10 seconds to begin working once the code exchange is done. If your first billed request is refused with this code within that span, wait until it passes and resend. A refusal that continues afterward is a separate problem to investigate.